"Frankenprompt" is the word that the answer key of the anthropics/single-agent-loop-kit support-desk example uses for the router prompt, because teams added rules that contradict each other. The orders team says to call orders before shipping, while the shipping team says to route delivery questions to shipping first. The returns team's rule sends a mixed request to returns even when it also needs something else. The key lists a further thing an audit should notice: three teams wrap `get_order` in `app/tools.py`.